**Q: As a video editor I'd normally vary the coverage. Which camera moves does the QuickDesign skill tell Claude to avoid in creator-style ads?**

The QuickDesign CLI skill in anthropics/claude-plugins-community names four wrong defaults for UGC (creator-style) video:

- Moving from a mid-shot in segment 1 to over-shoulder in segment 2 and a close-up in segment 3.
- "Push in slowly on the speaker".
- "Cut to product close-up on the punchline".
- Giving each segment a `nano-banana-2` reference image (QuickDesign's image-edit model) that shows the same person from a different angle.

According to the skill, these choices produce a "shot-by-Director-of-Photography" feel that destroys UGC authenticity. They are ruled out as defaults, and multi-angle work remains available when the user explicitly requests it.